A former delegate in a Claude Enterprise organization can end up unable to open even the smart reports they personally ran, while copies they downloaded earlier remain untouched. Delegates are members such as team leads who run reports on assigned groups, departments, or cost centers without being admins. Having run a report doesn't preserve their ability to view it in smart reports. The cutoff comes at the point when they stop holding the permission called **Smart Reports delegated admin**.